**The same Claude Managed Agents create call works without `budget` and returns 400 with it. The amount format looks right. What else should I check?**

Look at the models involved. A session budget is enforced against list cost, the session's usage priced at public list rates, so a model without a list price can't be budgeted. A budgeted create returns a 400 when any participating model is unpriced.

The check goes beyond the agent you pass to the session. It also covers every roster agent, meaning the agents the main one may delegate to in a multiagent setup, and the advisor's model. One unpriced model in any of those places is enough to fail the request. Either use models that have a list price throughout, or create the session without a budget.